Deciding where a human stays in the loop and where the model may adapt is easier with a record of past customer conversations to consult. After the boundaries are drawn, testing remains the developers' job: each deterministic piece has to be checked against the requirement it enforces, with the tests updated whenever business rules change. The tool that uses historical conversations to help teams find those boundaries is Conductor, Cresta's agent builder.